# Worked example: how often does the operator get asked?

An operator supervises a Claude agent that uses the beta browser toolset in the Python SDK. The toolset calls `confirm` before each call runs, passing a `BetaConfirmContext` with the member (action) name, the input and the tab's URL, which can be `None`. `ask_user()` is the application's own prompt function.

```python
import json
from urllib.parse import urlsplit
from anthropic.tools.browser import BetaConfirmContext

GATED = {"javascript_exec", "file_upload"}

def shown(value: object) -> str:
    return json.dumps(value, ensure_ascii=True, indent=2)

def make_confirm():
    granted: set[tuple[str, str, str]] = set()

    def confirm(context: BetaConfirmContext) -> bool:
        name = context.member
        if name not in GATED:
            return True
        detail = shown(context.input.to_dict())
        page = context.tab_url
        where = shown(page) if page else "a tab with no URL"
        question = f"Allow {name} on {where}?\n{detail}"
        if page is None or urlsplit(page).scheme not in ("http", "https"):
            return ask_user(question)
        key = (name, page, detail)
        if key not in granted and ask_user(question):
            granted.add(key)
        return key in granted

    return confirm
```

Assume that the operator always says yes.

1. `left_click` on `https://example.com/a`: no prompt, because the member isn't gated.
2. `javascript_exec` with script S on `/a`: prompt, and the approval is stored.
3. Script S on `/a` again: no prompt, since member, URL and input all match.
4. Script T on `/a`: prompt, because the input differs.
5. Script S on `/b`: prompt, because the URL differs.
6. Script S twice in a tab with no URL: two prompts. Without an `http` or `https` origin, nothing is remembered.

The operator answers five prompts in seven calls.

A second operator should start from nothing. Every `make_confirm()` call produces a callable with an empty `granted` set, so call it once per toolset and give each user a separate toolset.

The operator's yes in step 2 applies to the page as the last state report showed it, and the page may change before script S runs.